Siobhan, a QA engineer, tried to confirm which model vets Claude's commands, but her search of the log came back empty. She had started Claude Code like this and asked Claude to run `curl https://example.com`:

```bash
claude --permission-mode auto --debug-file classifier-debug.log
```

She was testing `CLAUDE_CODE_AUTO_MODE_MODEL` (v2.1.302 or later), which chooses the classifier model that reviews actions in auto mode. When the log has no `classifier_request_started` line, the answer is in `/status` at the Claude Code prompt, under `Auto mode server`:

- `Enabled` means the server is set to review this session's calls.
- `Disabled` means the check hasn't tested her model yet. She should make sure the permission mode is auto and that no permission rule matches `curl`, then run the check again with the sandbox off.